# Troubleshooting: AWS STS federation to the Claude API fails

This entry covers workloads on Lambda, EC2, ECS or EKS that use Workload Identity Federation with the STS `GetWebIdentityToken` operation, exchanging an AWS-signed token for a Claude API access token.

## The STS client says the operation does not exist

`GetWebIdentityToken` is served only by regional STS endpoints. Pin the client to a region such as `us-east-1`. Then check your AWS SDK version as well, since it has to include the API.

To test token issuance apart from your application, run this inside the workload:

```bash
aws sts get-web-identity-token \
  --region us-east-1 \
  --audience "https://api.anthropic.com" \
  --signing-algorithm RS256 \
  --duration-seconds 300 \
  --query WebIdentityToken --output text
```

Once it prints a token, exchange that token directly at `https://api.anthropic.com/v1/oauth/token` and read the response.

## The exchange returns `401` with `Authentication failed`

This `authentication_error` doesn't say why the token was denied. Look up the deny reason in the Claude Console on the authentication history page, `platform.claude.com/keys/workload-identity?tab=history`.

On the AWS side, suspect the issuer first. An `iss` mismatch is the most common AWS-side cause. The federation issuer registered with Anthropic has an `issuer_url`, and it must be exactly the STS issuer URL of your AWS account. That URL has the form `https://<uuid>.tokens.sts.global.api.aws` and appears under **IAM > Account settings** in the **Get Token Issuer URL** field. It is unique to each AWS account, so a value copied from another account won't match.

## How to tell that it is fixed

Repeat the direct exchange. Success looks like an `access_token` with the prefix `sk-ant-oat01-` and an `expires_in` value given in seconds.